**Q: I use prompt caching and thinking with Claude, and I've been estimating those token amounts myself from text length. Does the API report real numbers?**

It does. The response from the Claude API's Create a Message endpoint includes a `usage` object, and both cache token counts and thinking token counts appear in it. Read them from there and drop the estimates.

The exact field names are in the endpoint reference at `https://platform.claude.com/docs/en/api/messages/create.md`. The same reference defines the other response fields, the stop reasons (values that say why a response ended) and the streaming event types, so it's also the page to use when you write code that parses full or streamed responses.